A video production company wants Claude never to erase footage in its storage service. The developer's idea is to forbid `DELETE` requests and the `/admin/` paths while leaving the rest of the host open.

A Claude Tag block entry, a Bundle rule created through the Claude Tag API (beta, Claude Enterprise only), can do that, but a partial block has two weaknesses. The service might expose the same action through a different method or path, so the block is less dependable. Agent Proxy also decrypts requests to the unblocked remainder of the host, as with an allow entry, and some tools can fail as a result.

Where possible, block the entire host. A new block entry defaults to every port, method and path, so this body for `POST /domains` is enough:

```json
{
  "match": {"hosts": ["api.example.com"]},
  "action": {"type": "block"}
}
```